A script that lists Bundles through the Claude Tag API (beta, Claude Enterprise only) can't prove by itself that `api.example.com` is unreachable from every Slack channel. Each channel's own Bundle is unreadable to the API and has to be opened in claude.ai, and each channel's environment needs a look too. Among the other Bundles, both credentials and allow entries matter, with wildcards such as `*.example.com` and `*` included. The reason for all this checking is that, in an Anthropic-hosted environment, a channel's Bundle can allow a host that a block entry in the workspace's Bundle refuses.